By week 8, a team following one example modernization schedule should have cut over to production and decommissioned the legacy system. Getting there means finishing a first full migration from on-premise servers to cloud, with AI agents doing four jobs: translating code with its exact business logic preserved, writing test suites for edge cases seen in production data, building API wrappers so the transition can be gradual, and documenting each transformation decision. The schedule is the example timeline in Anthropic's Code Modernization Playbook, where this phase spans weeks 5-8.